**Setting a thinking budget of 500 tokens on an older, pre-4.6 Claude model in PHP. Small is fine, yes?**

500 is too small. On models older than Claude 4.6, extended thinking is enabled with a fixed budget, and that budget has two limits: it must be at least 1024, and it must be less than `maxTokens`. A valid request in the Anthropic PHP SDK:

```php
$message = $client->messages->create(
    model: $model, // a model older than Claude 4.6
    maxTokens: 16000,
    thinking: ['type' => 'enabled', 'budgetTokens' => 1024],
    messages: [['role' => 'user', 'content' => 'Solve: 27 * 453']],
);
```

A budget equal to `maxTokens` breaks the upper rule. Claude 4.6+ models use adaptive thinking instead, and Opus 4.7+, Sonnet 5+, and Fable and Mythos 5/5.1/5.2 return a 400 for a budget.